A retailer using a meeting-notes product hears that Anthropic approved its application and announces internally that prompts are no longer stored. The product's developer knows that the retailer's calls still run through the same place as last week.

Approval alone doesn't change retention on Claude Platform. A vendor whose end customers apply to Anthropic for zero data retention (ZDR) runs two Claude API workspaces: one with ZDR for approved end customers and one with 30-day retention for all others. ZDR applies to an end customer only after the vendor moves its traffic.

The developer first retrieves the retailer's user profile by ID and confirms that `programs.efs.features.data_retention_exemption.status` is `active`. The next step is sending the retailer's requests through the workspace with ZDR. The vendor should also tell the retailer that ZDR starts with that move, so the announcement matches the actual date.